**Q: New to Claude Code. I see it has skills like `/simplify`. Can I make one of my own, and where would the file go?**

Yes. `/simplify` and `/loop` are bundled skills that ship with the Claude Code CLI, but you aren't limited to the bundled ones. To build a custom skill, create a folder for it under `.claude/skills/` and put a file named `SKILL.md` inside. The pattern is `.claude/skills/<name>/`, where `<name>` is the name you choose for the skill. A skill called `release-notes`, for instance, would have this path:

```
.claude/skills/release-notes/SKILL.md
```